**Sandbox release and rebuild in Claude Tag: what persists**

Claude Tag releases a Slack thread's sandbox when the thread goes quiet and builds a fresh one on the next reply. Across that cycle, the thread and its visible work persist, along with anything pushed to a branch, opened as a pull request, or posted into Slack. Files that existed only inside the sandbox do not persist. To keep files Claude generated, ask it to push them to a branch or post them in the thread.